A market analyst needs a spreadsheet model of supplier prices by Friday. The prices are scattered across web pages, and he dreads pasting them cell by cell into Excel.

On its own, Claude in Chrome navigates, extracts information and takes actions in the browser. That covers the gathering. To get a finished file, he pairs it with Claude Cowork. In that pairing Chrome becomes the research layer: Claude collects information from the web, and Claude Cowork then produces finished files such as Excel workbooks, PowerPoint decks and formatted reports. Anthropic presents this as a way to move from browser research to deliverables without copying and pasting, so the analyst asks for the workbook and lets the two products split the job between them.